**Q: We're about to ship a Windows desktop client on the Zoom Video SDK. Is there a list of things to verify first?**

The Zoom plugin's UI Integration Guide for the Zoom Video SDK on Windows includes a production checklist to use before deploying. It has eight items, covering audio, video, memory, threading, disposal, frame rate, error handling and cleanup:

```
[ ] Audio: Set audioOption.connect = false, start in onSessionJoin
[ ] Video: Subscribe only after onUserJoin/onUserVideoStatusChanged
[ ] Memory: Track and cleanup all native handlers
[ ] Threading: Marshal all UI updates to main thread
[ ] Disposal: Implement IDisposable with destructor/finalizer
[ ] Frame Rate: Throttle video at 30fps to prevent UI lock
[ ] Error Handling: Try/catch all SDK calls
[ ] Cleanup: LeaveSession before Cleanup on app close
```

Three entries concern ordering: audio starts in the `onSessionJoin` callback rather than during join, video subscription waits for `onUserJoin` or `onUserVideoStatusChanged`, and `LeaveSession` comes before `Cleanup` on app close.